Avoiding a gap between past and live events in a Claude Managed Agents session comes down to call order. A client subscribes to live events first and reads the history second, on the first connection and on every later one. The TypeScript reference custom tool loop follows this order and also quits when the retrieved session has status `terminated`. On the beta sessions client, the sequence is `events.stream`, then `retrieve`, then `events.list`.

```typescript
const stream = await client.beta.sessions.events.stream(session.id);
const current = await client.beta.sessions.retrieve(session.id);
if (current.status !== "terminated") {
  for await (const event of client.beta.sessions.events.list(session.id)) console.log(event.type);
}
```